**Is there a way to build apps with Replit from inside Claude?**

Yes. Replit is listed as a plugin in the Claude marketplace, under the tagline "Turn ideas into apps and websites instantly." The plugin is built on Replit's MCP server, the component that exposes Replit's tools to Claude. According to the listing, that server lets users create, update, and manage full-stack applications, both web and mobile, directly from Claude. The instructions are given in natural language, so a user describes the app or the change in ordinary words inside the Claude conversation. The marketplace page offers an "Add to Claude" link for the plugin.